Access Transparency enrollment creates the one exception to when the Activity Feed of Anthropic's Compliance API begins. Ordinarily, recording starts the first time an organization enables the Compliance API, and nothing earlier is backfilled. For an organization enrolled in Access Transparency, those events are recorded even while the Compliance API is off, so some of them can predate the first enablement and still be present in the feed.